An operations manager wants every Monday's stock summary to arrive in the same layout, so that her team knows where to look. The `weekly-report` skill in StockPilot, Anthropic's Code with Claude 2026 workshop project about an outdoor-gear retailer's inventory agent, fixes such a layout with a markdown template. Its title and headings are these:

```markdown
# Inventory Report — {{warehouse or "All Warehouses"}} — week of {{date}}

## Stockouts (on_hand = 0)
## Low Stock (below reorder point)
## Open POs
## Forecast Risk
```

The title names one warehouse, or "All Warehouses", along with the week's date. Four sections follow in order: items with nothing on hand, items below their reorder point, open purchase orders (POs), and forecast risk. This is the weekly format; the daily version drops Open POs and Forecast Risk.